**For my usage report I'm adding thinking tokens on top of output tokens. Is that the correct total?**

That double-counts. On the Claude API, `output_tokens` already includes the thinking, and `thinking_tokens` (under `usage.output_tokens_details`) tells you how much of that total it was. In one run of a tool-using agent on Claude Opus 5.5, a turn had 595 output tokens, 99 of them for thinking. The output total for that turn is 595, with the 99 inside it.

Thinking does show up in a second place, though. It returns as input on later requests, since an agent sends its earlier responses back in the message history. A report should therefore treat thinking as a share of output when it's generated and expect it again on the input side afterward.